**Q: We have no Plant setup page for Claude for Manufacturing, only a plant context block in `CLAUDE.local.md`. I assume the skills ignore that and we have to start over?**

No, the skills have a fallback for that case. When there is no `Plant setup: <company>` page and no file at `profile_path`, the location where `plant_setup.py find` says the plant profile is, they read the `## Plant context` block from `CLAUDE.local.md` in Claude Code. In Cowork they read it from the project's memory. The plugin's `shared/replies.md` calls that block an older profile.

A separate rule covers sessions with no artifact tools, or where a call to those tools is refused. The skills then use the files as printed and say nothing about a page.